The `claude-api` skill and the ultrareview command both changed in version 2.1.286 of Claude Code, Anthropic's agentic coding tool. The skill's Managed Agents examples were changed to create environments with limited networking. Separately, the browser link was removed from the output of both forms of the command, `/ultrareview` and `claude ultrareview`.